Adding a person to a Discord bot whose policy is already locked to `allowlist` does not require reopening pairing in Claude Code's Discord channel plugin. The user turns on Developer Mode under User Settings → Advanced in Discord, right-clicks the person, picks Copy User ID and runs:

```
/discord:access allow <id>
```

The other route for a missing person is to have them DM the bot and then approve them with `/discord:access pair <code>`. For the locked state, Copy User ID is described as the clean path by the plugin's `/discord:configure` skill.